A yes-or-no column named "signed off" sits in a marina operator's tracker of Claude security controls. The developer fills it with a single test: yes if the sign-off object exists, no if it is empty.

Both answers can be wrong. In Security posture results from the Claude Compliance API, a control's `attestation` field can hold an attestation that is not in effect. An example response shows `oauth_conditional_access` with an attestation in `state` `review_due` while its `status` is `not_attested`.

A `null` is no proof that nobody attested either. The field is `null` while `status` is `descriptive`, `not_applicable`, or `not_evaluated`, and in some other cases where the response leaves an attestation out. The tracker should read `status` and the attestation's `state` together, and word the empty case as "no attestation shown."